**The `/matter-update` Skill in the Litigation Counsel Plugin**

The Litigation Counsel plugin (`litigation-legal`) in the GitHub repository anthropics/claude-for-legal supports in-house counsel who manage a portfolio of matters. One of its skills, `/matter-update`, appends a dated event to a matter's history file and refreshes that matter's row in the log. It covers new developments, status changes, risk re-assessments, deadline shifts and changes in settlement authority. Its argument hint is:

```
[slug] [brief event description]
```

The slug is the identifier that names a matter's folder and locates its log row.

The skill states its purpose in one line: "The portfolio only stays useful if it stays current." It therefore sets out to make logging cheap, which it describes as "two minutes of structured capture, no freeform drift."

Four files under `~/.claude/plugins/config/claude-for-legal/litigation-legal/` supply the context. In `matters/_log.yaml`, Claude is to find the matter's row. The file `matters/[slug]/history.md` is where the new entry goes. The file `matters/[slug]/matter.md` serves as a reference and is not to be rewritten. `CLAUDE.md` provides risk calibration if risk is being re-assessed.

The workflow that the skill gives Claude uses those files in order. Claude first confirms that the slug exists both in the `matters/` folder and in `_log.yaml`. It next prompts for the event type, the date, a summary and any log field updates. A dated entry is then appended to `history.md`, and `_log.yaml` is updated by setting `last_updated` to today and applying whatever field changes were given. The last step is to confirm.